A desktop engineer at a retail chain is about to give Claude Desktop's local Microsoft 365 connector a list of Microsoft Purview sensitivity labels to block. Her device inventory shows a wide spread of app versions across the stores, and she wonders whether to push the list now and update later.

The update should come first, because enforcement depends on the version:

* Before 2.37337.1, Claude Desktop ignores the list.
* Starting with 2.37337.1, files are checked.
* Starting with 5.1231.0, email is checked.

A laptop on a version between the last two would block a labeled Word file but not check email. She should also look at which devices use the `staggered` release channel, since those receive releases later and may lag behind the versions that the list needs.